Claude Tag puts Claude directly inside a Slack workspace. Using it is a matter of tagging Claude in any thread, which gets help in channels and threads where the conversation is already happening. It also lets a user bring Slack context into their Claude conversations. Among the ways of working with Claude, Claude Tag is the one best suited to team collaboration, meeting prep and quick answers in context.